When the address that a Kubernetes dispatcher uses sends back a redirect, an upgrade of self-hosted Claude Managed Agents from 0.16.0 or earlier calls for the server's final address in its place, since the new dispatcher won't follow the redirect. Timing matters for this fix. The dispatcher is the component that manages sandboxes, and changing its address while it runs can cause it to delete sessions' files. Shut it down first, then update `ANTHROPIC_BASE_URL`.